Goodnotes generates structured diagrams from Mermaid syntax, according to its listing in the Claude marketplace. Flowcharts, mindmaps and timelines are the diagram types that the listing gives as included examples. Of the three tools offered with the Goodnotes listing, the one named for this format is `generate_mermaid_diagram`.